`"stream": true` is the JSON body field that turns on streaming for a raw HTTP request to the Claude Messages API. The endpoint and the three headers stay the same as for a non-streaming call. What changes is the response, which arrives as a stream of Server-Sent Events (SSE).

```bash
curl https://api.anthropic.com/v1/messages \
  -H "Content-Type: application/json" \
  -H "x-api-key: $ANTHROPIC_API_KEY" \
  -H "anthropic-version: 2026-10-21" \
  -d '{
    "model": "claude-opus-5-6",
    "max_tokens": 64000,
    "stream": true,
    "messages": [{"role": "user", "content": "Write a haiku"}]
  }'
```